**Q:** Agent Skills are basically prompt files, right? Surely adding one from an unknown author is lighter than installing software.

**A:** That assumption is the risky one. A malicious Skill can direct Claude to run arbitrary code, access sensitive files, or transmit data externally. For that reason, never deploy a Skill from an untrusted source without a full audit. Give Skill installation the same rigor that you give to installing software on production systems. In an enterprise, the audit means working through the review checklist, starting with reading everything in the Skill directory (`SKILL.md`, referenced markdown files, scripts, and resources) and running any scripts in a sandboxed environment.